Type is a plugin listed in the Claude marketplace at claude.com/marketplace/plugins/type. Its tagline reads "Bring your team's context, tools, and work to Claude". The listing describes Type as "a shared workspace where teams build on each other's AI work", and the page carries an "Add to Claude" link.